**Q: Why does `on-work.sh` block until the worker finishes instead of launching it in the background?**

Returning early would end the work. In the OpenShell demo in anthropics/claude-quickstarts, a work item is the queue entry a Claude Managed Agents session gets each time it has something to run. The `ant` CLI stops that work item as soon as the poller's `--on-work` script returns. The demo's script, `on-work.sh`, therefore waits for the worker (`ant beta:worker run`) to exit before it returns. The result is that one poller, meaning one `ant beta:worker poll` process on the host, serves one session at a time.